A platform engineer at a game studio wants a chart of the outside hosts Claude tries to reach while doing tasks that employees start in claude.ai. She expects a log of attempted connections that she can pull each night and count by host.

The Compliance API for Claude Enterprise has no such log. When a chat continues in a session in the cloud, no endpoint lists the network connections that the session attempts. Network activity is visible only through the tool calls and results that the endpoints return.

Her chart has to be built from those records. Get chat messages returns Claude's work in each message's `content`: a `tool_use` block gives the tool's `name` and `input`, and a `tool_result` block gives the output, matched by `tool_use_id`. She should label the chart as activity seen in returned tool calls, since it won't be a list of all attempted connections.